A file 404 in the Claude Compliance API, type `not_found_error`, has two basic causes: the file ID does not exist in any organization that the key can read, or the file has been deleted. Deletion can be indirect. When a chat is deleted in claude.ai, the files attached to it are usually deleted as well, with some exceptions, while the chat itself remains listed.